**Q: I've built voice apps before. I assume the ElevenLabs <> Claude cookbook wants me to run its script first and treat the notebook as an appendix?**

The recommended order is the reverse. The ElevenLabs <> Claude cookbook in Anthropic's claude-cookbooks repository suggests setting up the environment, then working through the notebook, and running the script last.

It contains two pieces. The Low Latency Voice Assistant Notebook is an interactive, step-by-step tutorial on minimizing latency through streaming. The WebSocket Streaming Script is what the cookbook describes as a production-ready conversational voice assistant, with continuous microphone input, gapless audio playback and the lowest possible latency using WebSocket streaming. The script is meant to be run after the notebook's concepts are understood.